A code-audit service lets customers submit any GitHub project for review, and its developer plans to mount each one into the agent's sandbox. The assumption is that the project's files are merely material to be examined.

That assumption fails in Claude Managed Agents (beta). An agent that has the `read` tool loads skills from a mounted repository's `.claude/skills` directory and takes them as agent instructions. No review step sits between the repository and the agent. Whoever can write to that directory can therefore supply instructions to the agent, and this matters whichever other tools the agent holds.

The recommended practice is to mount only repositories you trust. The audit service's own internal repositories may qualify. A project that a stranger submitted counts as untrusted input, meaning text that someone outside the team can write, and should not be mounted unless the team has grounds to trust it.